# Case study: choosing the snapshot for background compaction on the Claude API

A tutoring app on `claude-haiku-5-5` sends thinking blocks back on every turn and compacts in the background (beta header `compact-2026-09-04`). Students keep typing while the API writes the summary, and the turns that arrive in that window become kept turns, the ones placed after the compaction block. The app's other mode, compaction that keeps recent turns, produces kept turns differently: they are whichever turns it leaves out of the compaction request.

**First draft.** The snapshot to be summarized was the history at whatever instant a timer fired. Sometimes it ended on a `user` message with another `user` message next in line. Sometimes the next entry was a mid-conversation `role: "system"` message. In either case the API merges the first kept message into the last summarized message, and the conditions for valid kept thinking on a model with preserved thinking no longer hold.

**Revision.** The app now compacts precisely the `messages` of a request it has already sent. Claude's reply to that request becomes the first kept message.

**A second hazard.** The background worker built its own short `system` prompt and omitted `tools`. Kept thinking requires both parameters to match across the requests that generated the thinking, the compaction request, and the requests that come later, so the worker now copies them from the conversation.

**One allowed difference.** The app's catalog contains tools marked `defer_loading: true`. Such a tool is the exception to the matching rule, but only when nothing has referenced it.